To authenticate a headless Zoom bot, its JWT is assigned to `AuthContext.jwt_token` and passed to the auth service:

```cpp
AuthContext auth_ctx;
auth_ctx.jwt_token = your_jwt_token;
CreateAuthService(&auth_service);
auth_service->SDKAuth(auth_ctx);
```

Initialization comes earlier, in a file that includes `zoom_sdk.h` and uses `USING_ZOOM_SDK_NAMESPACE`:

```cpp
InitParam init_params;
init_params.strWebDomain = "https://zoom.us";
init_params.enableLogByDefault = true;
init_params.rawdataOpts.audioRawDataMemoryMode = ZoomSDKRawDataMemoryModeHeap;
InitSDK(init_params);
```

This order, initialize first and then authenticate, is how the quick start for the Zoom Meeting SDK for Linux proceeds in the `meeting-sdk/linux` skill of the partner-built Zoom plugin, found in the anthropics/knowledge-work-plugins repository.